**Comparison: Claude Opus 5.5 and Claude Opus 5 in four companies' own evals**

Optiver, Deloitte, Factory and Box each compared Claude Opus 5.5 with Claude Opus 5 on tests they built themselves. Several results depend on the effort setting, which determines how much a model reasons, checks and explores before it answers. More effort often means more tokens.

| Company and test | Effort settings | Quality | Resource use by Opus 5.5 |
|---|---|---|---|
| Optiver (global trading firm), agentic coding suite | Both at high | Opus 5.5 matched Opus 5's judged quality | 31% fewer agent turns, 21% fewer output tokens |
| Optiver, market-data evaluation | Not given | 96.3% of available marks vs. 93.2% for Opus 5; first of eight models tested | 39% fewer output tokens |
| Deloitte, code review | Opus 5.5 at lowest, Opus 5 at high | 72% of known bugs caught vs. 56% | Not given |
| Factory (enterprise AI coding agents), internal evals | Opus 5.5 at medium, Opus 5 at high | Matched | 20 to 25% fewer output tokens |
| Box (Intelligent Content Management platform) | Not given | Same level of quality | A third of the tokens Opus 5 used |

Some rows need context. Results on Optiver's coding suite vary more from run to run. In the market-data evaluation, Opus 5.5 spotted an unusually regular pattern in its first calculation, went back to the original timestamps, found that they had been rounded and reran the comparison at full precision. Factory's finding made Opus 5.5 the first Anthropic model it would default to at medium effort.

Each figure is the company's own result on its own tasks.